Claude Code 2.1.273 added five request headers intended for LLM gateways. They are `x-claude-code-request-class`, `x-claude-code-agent-type`, `x-claude-code-prev-tool-durations`, `x-claude-code-compaction` and `x-claude-code-context-compacted`. Claude Code is Anthropic's agentic coding tool for the terminal, and in this release the headers are opt-in, so a user turns them on by setting an environment variable to `1`:

```bash
CLAUDE_CODE_GATEWAY_HINT_HEADERS=1
```